`memories.create` writes a document into an existing Claude Managed Agents memory store (beta), and it is the call used for seeding: the optional step of loading reference material before any agent has run. The Python method takes the store ID first, followed by `path` and `content`.

```python
store = client.beta.memory_stores.create(
    name="User Preferences",
    description="Per-user preferences and project context.",
)

client.beta.memory_stores.memories.create(
    store.id,
    path="/formatting_standards.md",
    content="All reports use GAAP formatting. Dates are ISO-8601...",
)
```

The resulting document, called a memory, may be no larger than 100 kB, or about 25k tokens.